Claude Code has four interactive resume messages for a session that it can't return to its git worktree, the separate working directory with its own files and branch where the session ran. Each message is identified by how it starts:

```text
Your worktree <path> no longer exists
Could not verify your worktree <path> this time
Did not re-enter your worktree <path>
Could not re-enter your worktree <path>
```

They appear when you resume the session interactively. Non-interactive `claude -p` runs and the Agent SDK print messages in different shapes, beginning with `Error:` or `Notice:`.